# Translating Questions into SQL with Claude and a Schema

Text-to-SQL means turning a question written in everyday language into a database query. The Claude Cookbook notebook "How to make SQL queries with Claude", published March 3, 2024, demonstrates the technique in Python with the `anthropic` SDK and the model `claude-opus-5-5`. Claude receives a schema, which is a description of a table's columns and their types, together with a question. The query that comes back is then tried against a SQLite test database.

Schema and question travel in one prompt. The schema opens it, the output instructions sit in the middle, and the question closes it:

```text
Here is the schema for a database:
{schema}
Given this schema, can you output a SQL query to answer the following question? Only output the SQL query and nothing else. Do not wrap it in a code block.
Question: {query}
```

The notebook's table is named employees and has the columns id, name, department and salary. Asked "What are the names and salaries of employees in the Engineering department?", `claude-opus-5-5` produced this statement:

```sql
SELECT name, salary
FROM EMPLOYEES
WHERE department = 'Engineering';
```

Work is divided between the model and the program. Claude's part ends once the SQL text is written, and the Python application is what runs it. With `conn` as the open `sqlite3` connection, `cursor` as its cursor and `sql_query` holding the generated statement, the program fetches the rows, prints them and releases the connection:

```python
results = cursor.execute(sql_query).fetchall()
for row in results:
    print(row)
conn.close()
```

For the Engineering question, the printed rows were `('Jane Smith', 75000)` and `('Emily Brown', 80000)`.